A portfolio-minded advisor notices that a client's mix differs from the nearest model portfolio, and wants to know whether that gap matters in risk terms, not only in percentage points.

Anthropic's Claude for Financial Advisors plugin builds this into its `/pre-meeting` skill. Once the saved portfolio exists on the analytics platform (for example BlackRock Advisor Center), Claude is told to run the platform's allocation, risk and scenario reads and its fund-health read. A further step follows: Claude benchmarks the risk read to the closest model that the allocation read returns. That benchmarked call returns tracking error and the active contribution behind it, which is what turns an allocation difference into its impact. The results are read according to the plugin's rule files, `partials/rules/platform-analytics.md` and `partials/rules/fund-health.md`.